An analytics team at a publishing house sends requests to three models: Claude Opus 5.5, Claude Opus 5, and Claude Opus 4.8. After hearing that an early-access feature had graduated, their lead, Amara, drafted a change to strip its opt-in header from all three code paths. A reviewer asked whether that was right for every model.

It was right for only one. Anthropic's changelog states that fast mode left research preview for Claude Opus 5.5, where the `fast-mode-2026-02-01` beta header is no longer needed. On Claude Opus 5 and Claude Opus 4.8, fast mode is still a research preview, and Anthropic says to keep the beta header on requests to those two models.

Amara should limit the removal to the Opus 5.5 path. Alternatively, she can leave the header on all three, because nothing breaks if Opus 5.5 requests still send it.